**`debug_testcase` in the testdino-runs skill**

`debug_testcase` is the TestDino tool that the `testdino-runs` skill assigns to historical debugging. The skill, which is part of the TestDino plugin in the GitHub repository anthropics/claude-plugins-community, tells Claude to use it when the user wants root-cause analysis and recommendations across historical runs, not just a single-run snapshot. It is the fifth and final step in the skill's preferred flow for inspecting automated test results.